An enterprise seller at a payroll company is late in a deal when the buyer says a rival is cheaper and asks for a written case to take to finance. The close date also needs moving.

The Deals group of Anthropic's Sales plugin, in the GitHub repository anthropics/knowledge-work-plugins, covers all of it. `handle-objection` works through an objection or competitive threat with responses and proof points from the seller's own history. `competitive-intelligence` sets out the play against a named competitor in a deal, plus win/loss patterns and battlecards across the book. For finance, `close-plan` produces a business case and mutual action plan: why buy, why now, and the dated path to signature. To move the date, `update-opportunity` updates stage, close date, next steps, amount or forecast category, with a before and after.